**Q: Where can I see which Slack channels are driving our Claude Tag spend? And will it show me the actual requests behind the numbers?**

Open the Claude Tag analytics page at https://claude.ai/analytics/claude-tag. It reports spend broken down two ways: by channel and by kind of work.

It won't show you the requests themselves. Neither the analytics page nor any other page in Slack or in Claude Tag admin settings displays the individual messages people send Claude. To see what was asked in a given channel, read the Slack threads where Claude worked, which every member of that channel can do. If your organization is on the Enterprise plan with the Compliance API enabled, session transcripts are also readable through that API.